# How to compact a conversation with the TypeScript Claude Agent SDK

The `/compact` command shrinks a session's history. Older messages are summarized and important context is kept. Because it works on what has already been said, it requires a conversation that holds enough earlier messages to summarize.

**Step 1: build history.** Run an ordinary `query()` and put its loop inside `try`/`catch`. A single-shot `query()` throws after it yields an error result, for example when it reaches `maxTurns`. Catching the exception keeps the script alive for step 2.

**Step 2: send `/compact` to the same conversation.** The option `continue: true` attaches the second call to the conversation from step 1.

```typescript
import { query } from "@anthropic-ai/claude-agent-sdk";

try {
  for await (const message of query({
    prompt: "Explain what this project does",
    options: { maxTurns: 2 }
  })) {
    if (message.type === "result" && message.subtype === "success") {
      console.log(message.result);
    }
  }
} catch (error) {
  console.error(`Session ended with an error: ${error}`);
}

for await (const message of query({
  prompt: "/compact",
  options: { continue: true, maxTurns: 1 }
})) {
  if (message.type === "system" && message.subtype === "compact_boundary") {
    console.log("Pre-compaction tokens:", message.compact_metadata.pre_tokens);
    console.log("Trigger:", message.compact_metadata.trigger);
  }
}
```

**Step 3: read the report.** The outcome comes as a system message whose subtype is `compact_boundary`. Its `compact_metadata` object has `pre_tokens`, the token count before compaction, and `trigger`, which reads `manual` when you sent `/compact` yourself. A sample run prints `Pre-compaction tokens: 1842` and `Trigger: manual`.

The `compact_boundary` message is emitted only if compaction really took place. If the second loop prints nothing, the history was not compacted.